**How to run the preserved-thinking self-test on the Claude API**

Claude models with preserved thinking, such as Claude Fable 5.2, sign each `thinking` block with a record of the system prompt, tools and messages that came before it, so editing earlier history invalidates the block. The Python script `drop_block_probe.py` has a self-test that shows whether the API reports such an edit for your requests.

1. **Set a credential.** The probe calls `/v1/messages` and reads `ANTHROPIC_API_KEY`, which it sends as `x-api-key`, or `ANTHROPIC_AUTH_TOKEN`, which it sends as a bearer token. If your shell exports both, the token alone goes out. Use a test key.

2. **Settle the cost.** A run makes three short calls at the model's normal rates: a one-turn conversation that mints a thinking block, an unedited replay of it as turn two, and a replay whose first user message has been changed. State the cost and get approval from the person you are working for before starting.

3. **Match your production betas.** The value `thinking-binding-controls-2026-08-01` is sent on every run. Add `--beta <value>` for any other beta that your production requests carry. On the Claude API the command works without that flag.

4. **Run it**, replacing the model id with the one your code targets:

```text
python3 shared/preserved-thinking-migration/drop_block_probe.py --self-test --model claude-fable-5-2 --yes
python3 shared/preserved-thinking-migration/drop_block_probe.py --self-test --model claude-fable-5-2 --yes --mode error
```

With the first command, the edited replay should lose its thinking block. With `--mode error`, that replay should fail with the 400 instead.

5. **Keep the evidence.** Save the responses to both the honest and the edited replay in your migration report.